A video-streaming company runs several jobs on Opus 4.x models, and they compete for the same request allowance. The heaviest is a Claude Opus 4.8 agent that refactors data pipelines over many steps.

Moving that agent to Claude Opus 5 helps in several ways. Opus 5 has its own rate-limit bucket, separate from the combined Opus 4.x pool, so the agent stops drawing on the other jobs' limit. It is a drop-in upgrade from Opus 4.8 with the same feature set, meant for complex agentic coding and enterprise work. It is strongest on deep reasoning, agentic and long-horizon work, and test-time compute scaling. The prompt-cache minimum also falls from 1024 tokens to 512.

The agent should handle `stop_reason: "refusal"` before reading `content`. If the team needs more capability still, the Fable models remain the highest-capability tier.